# Troubleshooting: new Claude Desktop sessions start on a different model after an update

**Symptom.** On a third-party (3P) deployment of Claude Desktop, where models come from a provider such as Amazon Bedrock, Vertex AI or Foundry, new sessions open on another model than before.

**Likely cause.** Version 19.39161.7 (2026-12-21) brought support for Claude Opus 5.6 and Claude Sonnet 5.6, and it changed starting models where `inferenceModels`, the administrator's list of models, is unset. Find the row that matches your deployment.

| Situation, with `inferenceModels` unset | Starting model after the release | To change it |
|---|---|---|
| Amazon Bedrock in the US, people sign in with AWS | Opus 5.6 | List the models you want in `inferenceModels` |
| No saved model, and the provider gives no model list (Vertex AI, Bedrock Mantle, some sign-in methods) | What the short name `opus` now means | List the older model in `inferenceModels` |
| No saved model, on Foundry, which also gives no model list | What the short name `sonnet` now means | List the older model in `inferenceModels` |
| Amazon Bedrock, no saved model, and the app gets AWS's model list | A current model with a geographic profile, such as `eu.`, ahead of one with only `global.` | List the `global.` model first in `inferenceModels` |

**Check the position in the list.** For a `global.` Bedrock model to be the starting model, it has to be the first entry.

**Check the app version.** Claude Sonnet 5.6 works best with v19.39161.7 on third-party deployments. Update computers before people select that model.